Kenji, a solutions consultant, is setting up company search for a client. His first test request returns a page of HTML markup, and jq fails trying to parse it. He copied the address from the browser tab where the client's staff run their searches.

That address is the likely cause. According to the Glean API reference in the enterprise-search skill, part of Anthropic's claude-tag-plugins repository, an HTML body rather than JSON on any status almost always means `GLEAN_BASE_URL` points at the web UI host instead of the API/backend host. `GLEAN_BASE_URL` is the environment variable that begins every request address, as in:

```
${GLEAN_BASE_URL}/rest/api/v1/search
```

The clue applies whatever the status code is, so the format of the body is what Kenji should look at. He sets `GLEAN_BASE_URL` to the API/backend host and repeats the `POST` request.